# Porting guide: taking a custom tool from the Messages API to Managed Agents

A custom tool is one that you define yourself, such as an order lookup named `get_order_info`. Claude Platform supports custom tools in two products, and each has its own vocabulary for declaring a tool, receiving a call and returning a result.

| Stage | Messages API | Managed Agents |
| --- | --- | --- |
| Declaring the tool | In the request's `tools` parameter | On the agent, with `type` `"custom"` |
| Receiving a call | A `tool_use` block in Claude's response | An `agent.custom_tool_use` event |
| Returning the result | A `tool_result` block in the next request | A `user.custom_tool_result` event, sent for an allowed call |

Three parts of the integration therefore change. The definition moves from the request to the agent. Code that read blocks out of a response now handles events. Code that built a follow-up request now replies to each allowed call with an event.

Check the platform before starting the port. Custom tools work through both products on these four:

- Claude API
- Amazon Bedrock
- Claude Platform on AWS
- Claude Models on Google Cloud (Anthropic managed)

On these three, they're available through the Messages API only:

- Amazon Bedrock (bedrock-runtime)
- Claude Models on Google Cloud (Google managed)
- Microsoft Foundry

The names are close, so read them in full: Amazon Bedrock and Amazon Bedrock (bedrock-runtime) fall in different groups, as do the two Google Cloud offerings. Model choice is not a constraint, since every Claude model supports custom tools, from Claude Haiku 4.5 to Claude Opus 5.6.